Consider a long report that Claude stops writing because of a refusal, after its server tools have completed. Sending the unfinished text along with the retry lets the second model produce just the missing portion, with no repeat charge for those completed tools. The trade-off is that the unfinished text counts as ordinary input and is priced that way. Continuing like this is a recommended way to control spend with fallback credit, a beta on Claude Platform.